The privacy-legal reg-gap-analysis skill in Anthropic's claude-for-legal repository plans fixes but does not implement them. It also does not interpret ambiguous regulatory language authoritatively. Where a regulation is unclear, Claude is told to say so in this form: "Section X could be read as [A] or [B]. [A] is the conservative read. Suggest outside counsel if this is material."